A user who asked for `ultracode` effort when opening agent view on a Claude Code version older than v2.1.210 got no error and no effect: the value was silently discarded. The v2.1.210 release fixed this so the value was accepted. Agent view is the research-preview screen that lists background sessions, and the flag involved is `--effort` on `claude agents`, written as `claude agents --effort ultracode`.